**Why summarizing an old session is expensive**

A Claude Code session left longer than the cache lifetime has no prompt cache remaining, so a request that repeats its history is processed as uncached input. Summarizing the conversation needs exactly such a request: system prompt, tools and history go out again with an instruction to summarize at the end. In an active session with a warm cache, that repeated material is read from the cache and the cost is far below what the context size implies. Timing thus decides the price of `/compact`, which peaks on a resumed old session.